# How to Choose Below-Level Scaffolds for a Social Studies Lesson

These steps follow rule R3 (teach-up via prerequisites) in the social studies reference of Anthropic's `k12-lesson-differentiation` skill, which directs how Claude supports students below proficiency level.

1. **Start from the two default prerequisites.** The reference notes that, unlike for math, the Learning Commons Knowledge Graph offers no explicit prerequisite mappings for social studies standards. Two stable defaults that fit nearly every lesson take their place: content vocabulary, and sourcing as a taught routine.

2. **Build the word bank from the lesson.** Extract the 4–6 key terms from the lesson's own source material. The terms needed to access the sources and tasks are the primary gate. Vocabulary counts as a prerequisite here, not just as a UDL (Universal Design for Learning) feature, even though rule R8 also requires it as a UDL default across all tiers.

3. **Ask whether sourcing has been taught.** Sourcing means asking who produced a document, why, and under what conditions. The skill calls it the foundational disciplinary skill and the prerequisite for contextualization and corroboration. Since disciplinary thinking skills follow no strict grade-level progression, what counts is whether the routine was explicitly taught, not which grade introduced it.

4. **Default to a guided annotation frame.** Unless the teacher confirms that sourcing is established practice in the class, the primary below-level scaffold is SOAPS (Source, Occasion, Audience, Purpose, Subject) or HAPP (Historical context, Audience, Purpose, Point of view).

5. **Shift the scaffold when conditions change.** Once the teacher confirms that sourcing is established, move the support toward contextualization. If the lesson targets corroboration, treat sourcing plus contextualization as the prerequisite baseline and scaffold from there.